**SDK versions and API versions in the Anthropic Java SDK**

Two version numbers matter to a Java application that calls Claude. One belongs to the library, as in `com.anthropic:anthropic-java:3.27.0`. The other is the Claude API version, a date-style identifier, and every request to the API uses one.

The two are linked through the library's major number. Requests use whichever API version was current when that major version of the SDK came out. Adopting a newer API version therefore means upgrading to a new major release of the SDK. Version 3.0.0 was the first to use API version `2026-10-21`.

The library's own numbering generally follows Semantic Versioning (SemVer), with two exceptions under which a backward-incompatible change may appear in a minor version:

1. The change touches internals that are technically public but were never intended or documented for outside use.
2. The change is not expected to affect the vast majority of users in practice.

Code that reaches into those public-but-internal parts is thus exposed even on a minor upgrade.

Class design also helps keep breaking changes down. The SDK is not built from data classes, since giving a data class an extra field is a backwards-incompatible change. Avoiding them means that adding a field to a class need not break callers each time.

A similar concern explains why enum-like types such as `Model` and `AnthropicBeta` are open classes. The API might be updated to respond with a value that an installed SDK has never seen. Plain Java `enum` classes are not trivially forward compatible, and that situation could surface as a runtime exception if the SDK relied on them.